**Am I right that I can either browse for Claude Cowork plugins myself or let Claude recommend one?**

Yes, both routes exist. You can look through the available plugins in the Claude Cowork plugin marketplace and pick one yourself. Alternatively, you can wait for Claude to suggest a plugin, which it may do when it notices that your request would benefit from one. In both cases you end up with the same kind of thing: an installable package that bundles some combination of skills, subagents, and connectors around a specific job.